An afternoon of back-and-forth design followed by a long run that nobody supervises can use two different settings on Claude Fable 5.2. The planning might happen at `medium` effort, with effort (how much the model thinks and spends) raised once the model works on its own. The raise does not have to be repeated on each turn, since it lasts until a later change supersedes it. This persistence describes per-message effort, a beta feature that uses the `mid-conversation-output-config-2026-07-01` header on platforms where it's available.